Contract terms and the Anthropic account representative are the two places where a Claude Platform customer learns whether it may receive records of Anthropic employees viewing its content, because only eligible customers get them. After the recording is on, the organization cannot disable it from the Claude Console, and it cannot do so through the API either. The feature with these conditions is Access Transparency, which reports such views through the Compliance API.